Bringing a new hire into a Claude Team or Enterprise organization, withdrawing an invitation that was sent, and removing a member who has left are all membership management tasks. A person with the User role is unable to perform them. Three built-in roles can handle all of these tasks: Admin, Owner and Primary Owner.